Before counting on recurring cloud runs being retrievable from Anthropic's Compliance API, check which product runs them. With Claude Code, the runs count as cloud sessions and are usually not returned, although one belonging to a project in the new projects experience (beta coverage) can be; the `project_ids[]` filter matters for that case. With Cowork, runs are remote sessions owned by the task's owner and linked to the task by `scheduled_task_id`.